**Our Ruby job ends with Claude having generated a file, and we want a local copy. How do we pull the bytes down, and is there anything to be careful about?**

Call `download` on `client.files` with the file's ID, then `read` the result to get the contents. `File.binwrite` puts them on disk:

```ruby
path = "output/result.bin"
File.binwrite(path, client.files.download(file_id).read)
```

The thing to be careful about is `path`. Have your application's own code choose it, as above, instead of using the name that the file itself carries. `file_id` is the Claude Files API identifier of the generated file. In the Anthropic Ruby SDK, `client.files` needs no beta header from version 1.64.0 onward, because the Files API is out of beta.